**Three checks before a draft is saved**

Is the terminology consistent? Do the examples follow the standard format? Are all required sections present? A code-free Agent Skill on Claude Platform can have Claude put these questions to a draft. Any issue is noted with a reference to the specific section, the content is revised, and the checklist is reviewed again. Finalizing and saving wait until every requirement is met. No script runs in this content review loop: Claude reads and compares, and the validator is a reference document, `STYLE_GUIDE.md`.